The analytics lead at a streaming service is writing a team wiki page about working with Adobe data in Claude. She has covered the tools whose names begin with `describe_`, `find_` and `upsert_`, but her count falls five short of the full set. She needs the ones she missed.

The Adobe Customer Journey Analytics plugin for Claude lists 24 tools, and those three groups account for 19 of them. The other five, as named on its marketplace listing, are two single tools and three list tools:

- `run_Report`
- `search_Dimension_Items`
- `list_Component_Usage`
- `list_FrequentlyUsedWith`
- `list_SimilarTo`

`run_Report` is the only tool with the `run_` prefix, and `search_Dimension_Items` is the only one with `search_`. The plugin's headline at claude.com/marketplace/plugins/adobe-cja is "Run reports using your metrics, dimensions, and segments," a line she can quote at the top of her page.